A two-person startup wants its Claude-powered app to look things up online and crunch numbers. Tomás, the backend engineer, has been pricing out a crawler and an isolated environment for running generated Python, and neither founder wants to maintain them.

Server tools on Claude Platform remove that work. The developer lists the tool in the `tools` array of a `messages.create` call, and Anthropic executes it on its own infrastructure. Tomás writes no tool code and hosts neither a sandbox nor a search crawler. In the Anthropic Python SDK, the declaration is one entry:

```python
import anthropic

client = anthropic.Anthropic()
response = client.messages.create(
    model="claude-opus-5",
    max_tokens=1024,
    tools=[{"type": "web_search_20260209", "name": "web_search"}],
    messages=[{"role": "user", "content": "What is Anthropic's latest model release?"}],
)
```

For the number crunching, he would declare `{"type": "code_execution_20260120", "name": "code_execution"}` in the same way.